**Q: The AI-native session with NTT, Mizuho and Mercari at Code with Claude was a 45-minute workshop, correct? Who spoke?**

No, it was a 30-minute slot on the Founder stage. "Building AI-native across industries with NTT, Mizuho and Mercari" was scheduled for 10:00–10:30 at Code with Claude. Three speakers were listed, one from each company named in the title:

- Carlos Donderis of Mercari
- Takashi Ebihara of NTT Inc
- Tatsuto Fujii of Mizuho Financial Group, Inc.

The 45-minute workshop that began at the same time was a different session, "How we Claude Code" with Jason Schwartz of Anthropic, scheduled for 10:00–10:45.